The seo-ai-visibility audit checklist in Anthropic's Small Business plugin has four technical checks that bear on whether crawlers can reach and read a site. Robots rules pass when no blanket disallow blocks search or AI crawlers by accident. The sitemap passes when it is present, current, lists real URLs and is referenced in robots.txt. Rendering passes when the main content appears in the raw HTML response, without JavaScript. Canonical tags pass when each page has one, pointing at itself unless the site is deliberately consolidating pages.